**Q: I've seen two conflicting figures for how much the Claude advisor writes: under 2,000 tokens and over 4,000. Which is right?**

Both, because they describe different kinds of task. With the advisor tool (beta on the Messages API, type `advisor_20260301`), a stronger advisor model gives guidance to your executor model, and harder problems draw substantially longer guidance. Lighter workloads typically see 1,400 to 1,800 tokens. Anthropic's hard reasoning benchmark averaged about 4,200 to 5,900 tokens with the tool's `max_tokens` unset.

Use the benchmark to size the savings ratio from a cap, which was roughly 7x at 2048 and roughly 10x at 1024. Don't treat it as a universal baseline for advisor output. Your own per-call numbers appear as `output_tokens` on the `advisor_message` entries in `usage.iterations`.